Style Advisor, the AI stylist that J.Crew launched on JCrew.com on November 12, 2026, was built by J.Crew's team with Claude Code. The team did not rely on a single model. It used multiple Claude models from Anthropic, ranging from Fable to Haiku, and matched each one to the work it does best. The versions involved were Claude Fable 5.1, Claude Opus 5.5, Claude Sonnet 5.5 and Claude Haiku 5.5.